New hires at a software company use an onboarding tool that explains how legacy services work. The explanations need code samples and a few headings, but they arrive so chopped up and bolded that the reasoning is hard to follow.

A detailed formatting prompt on the Claude API gives this level of control. The sample `<avoid_excessive_markdown_and_bullet_points>` prompt targets long-form content such as reports, documents, technical explanations and analyses. Its opening paragraph reads:

````text
When writing reports, documents, technical explanations, analyses, or any long-form
content, write in clear, flowing prose using complete paragraphs and sentences. Use
standard paragraph breaks for organization and reserve markdown primarily for `inline
code`, code blocks (```...```), and simple headings (## and ###). Avoid using **bold**
and *italics*.
````

Code and simple headings stay, while bold and italics are discouraged. Depending on the model, a prompt this strict can suppress structure the content needs. Claude Fable 5.1 already formats sparingly, so remove the prompt or use a shorter rule on that model.